AWS Secrets Manager holds the secrets that the agent in the Long-Horizon Coding Agent Demo (anthropics/riv2025-long-horizon-coding-agent-demo, archived) reads at runtime. `claude-code/{env}/anthropic-api-key` is the Anthropic API key, which is not needed if using Bedrock. `claude-code/{env}/github-token` is the default GitHub personal access token (PAT), used as a fallback. `claude-code/{env}/github-token-{org}` is an optional PAT specific to one organization. The placeholder `{env}` stands for the environment name, whose default is `reinvent`.